# A conversation before an independent check

An engineer briefs an auditor on the organization's Access Transparency transparency log, which is in beta and served by the Compliance API.

**Auditor:** Does Anthropic oblige you to verify this log?

**Engineer:** No. It's maintained whether or not we verify it. You can run the same steps on a sample of events from us, using an API key with the Activity Feed scope.

**Auditor:** The sample is several months old. Is that a problem?

**Engineer:** `axt-verify events FILE`, from Anthropic's open-source verifier, proves that exported events are still committed under the log's current checkpoint, however much later you run it. It doesn't read the Activity Feed again, though. For that, we re-export the range and compare it with this file.

**Auditor:** Your export has other activity types, and events from three child organizations.

**Engineer:** Rows of other activity types are skipped, not failed. The mixed organizations matter. Any event whose `organization_uuid` differs from `--org` fails with exit status `1`, so we'll split the file by organization, and you run each part with its own `--org`.

**Auditor:** What else in the file would fail?

**Engineer:** Any event whose leaf can't be rebuilt. Examples are a documented field that isn't a string, a field name that appears twice, and a `type` that's missing or is an unrecognized variant of an Access Transparency type.

**Auditor:** I'd rather calculate the proofs myself.

**Engineer:** You can. The proof endpoints are only a convenience. Hash tiles are the primary interface, and a tlog-tiles client with ECDSA note key support computes inclusion and consistency proofs from them. A generic client needs a thin wrapper that sends `x-api-key` and `anthropic-version`, plus the `organization_id` parameter if your key is a parent-organization key.